`maxProseWidth` is a setting that Claude Code, Anthropic's agentic coding tool for the terminal, gained in version 2.1.282. It sets an upper limit on how wide Claude's prose runs in a wide terminal. The limit covers prose only: tables and code blocks are not narrowed by `maxProseWidth` and keep the full width.